For a radio station's playlist-blurb writer, the worst moment to discover a bad setting is on air. Its TypeScript server picks a saved login through `ANTHROPIC_PROFILE`, and the developer wants a misnamed profile reported at boot.

With `@anthropic-ai/sdk` v1 (Claude API version `2026-10-21`), a client whose `ANTHROPIC_PROFILE` names a missing profile throws an `AnthropicError` on its first request. Version 0 skipped the missing profile, so such mistakes could go unseen.

Calling `loadConfig()` with no argument during startup surfaces the problem earlier. It follows the same lookup order as a client given no credential: `ANTHROPIC_API_KEY`, `ANTHROPIC_AUTH_TOKEN`, the profile named by `ANTHROPIC_PROFILE`, the workload identity federation variables, then the active profile on disk. It throws the same `AnthropicError` for a missing profile.